Making the Model Context Protocol (MCP) specification easier to read, more modular and simpler to maintain called for describing the data in a request apart from the remote procedure call (RPC) that carries it. Under this arrangement, a request such as `CallToolRequest` points to a payload model that is defined on its own. The structural refactoring that proposed it is SEP-1319, created on 2025-08-08 and since finalized.